**Failures that have nothing to do with the app's own quota**

A small trivia game generates quiz questions through the Claude API. It sends only a few requests a minute, yet some of them return HTTP 529 with the error type `overloaded_error`. The developer assumes the account has gone over a limit and looks for a quota to blame.

A 529 Overloaded response describes the state of the service. Its causes are high API demand or service capacity being reached. Exceeding the caller's own requests or tokens per minute is reported as a 429 `rate_limit_error`.

The overload is temporary and the error is retryable. The game should retry with exponential backoff, which means increasing the wait after each failed attempt. When it uses an Anthropic SDK, 5xx errors such as 529 are retried this way automatically, with `max_retries=2` as the default.